A colleague tells a medical-device-news startup's engineer that the cheapest thinking setting "barely hurts." Another says it wrecked their results. Both could be right.

Effort, the parameter governing thinking, tool calling, and self-verification, affects Claude models and tasks differently. Anthropic measured these drops:

- Claude Fable 5.2, `high` to `low`: 3.3 points on DeepResearch Bench II, where `high` cost 3.2 times as much, and 4.3 points on an internal defect-search benchmark, for 37% less.
- Claude Opus 5.5, `medium` to `low`: 34 points on that defect-search benchmark, for about a fifth of the cost, and 13.3 points on DRACO.

The two research results come from different models on different benchmarks, so they show that the answer varies, not why. The engineer should measure the model she ships on a sample of her own traffic.